# Side-by-side comparison: four Anthropic SDK clients for Claude on Amazon Bedrock

TypeScript, C#, Go and PHP each construct a Bedrock client in their own way, yet all four reach Claude Opus 4.6's US regional endpoint (CRIS) on `bedrock-runtime` with the same model ID, `us.anthropic.claude-opus-4-6-v1`. A regional endpoint keeps routing within a named geography, and the request must be sent to an AWS region that `us.` covers, such as `us-west-2`.

| Language | Import | Client construction | Request method |
|---|---|---|---|
| TypeScript | `AnthropicBedrock` from `@anthropic-ai/bedrock-sdk` | `new AnthropicBedrock({ awsRegion: "us-west-2" })` | `client.messages.create` |
| C# | `Anthropic.Bedrock` | `AnthropicBedrockClient` from `AnthropicBedrockCredentialsHelper.FromEnv()` | `client.Messages.Create` |
| Go | `github.com/anthropics/anthropic-sdk-go` plus its `bedrock` package | `anthropic.NewClient(bedrock.WithLoadDefaultConfig(context.Background()))` | `client.Messages.New` |
| PHP | `use Anthropic\Bedrock;` | `Bedrock\Client::fromEnvironment()` | `$client->messages->create` |

The request fields also follow each language's style. TypeScript passes an object with `model`, `max_tokens: 256` and `messages`. Go fills `anthropic.MessageNewParams` with `Model: "us.anthropic.claude-opus-4-6-v1"`, and its client uses the default AWS credential provider chain. PHP uses the named arguments `maxTokens`, `messages` and `model`, and `'global.anthropic.claude-opus-4-6-v1'` in `model` switches the call to the global endpoint.

C# awaits its credentials helper and throws when nothing comes back. Its default credentials take the region from the `AWS_REGION` environment variable:

```csharp
using Anthropic.Bedrock;
using Anthropic.Models.Messages;

AnthropicBedrockClient client = new(
    await AnthropicBedrockCredentialsHelper.FromEnv()
    ?? throw new InvalidOperationException("AWS credentials not configured.")
);

var response = await client.Messages.Create(new MessageCreateParams
{
    Model = "us.anthropic.claude-opus-4-6-v1",
    MaxTokens = 256,
    Messages = [new() { Role = Role.User, Content = "Hello, world" }],
});
```

One warning spans every row. On Bedrock, models numbered 4.6 or lower don't support API version `2026-10-21`, the latest SDK's default, and requests that send it can fail with a 400 error. Pin an earlier SDK version; for TypeScript, use `npm install @anthropic-ai/bedrock-sdk@0`.